Model railway hobbyists spend whole evenings designing track layouts with a Claude-powered planner. The Go developer wants those long chats summarized automatically, but has put the job off because she expects to work out a page of settings first.

Compaction, a beta feature of the Claude API, can be switched on with no fields set. In the Anthropic Go SDK, the edit is a pointer to an empty `anthropic.BetaCompact20260112EditParam`, placed in the `OfCompact20260112` variant of the edit union. The `compact-2026-01-12` beta must accompany it. Both belong on `anthropic.BetaMessageNewParams`:

```go
Betas: []anthropic.AnthropicBeta{"compact-2026-01-12"},
ContextManagement: anthropic.BetaContextManagementConfigParam{
    Edits: []anthropic.BetaContextManagementConfigEditUnionParam{
        {OfCompact20260112: &anthropic.BetaCompact20260112EditParam{}},
    },
},
```

She sends the params with `client.Beta.Messages.New(ctx, params)` and appends each reply using `resp.ToParam()`. The summary that compaction returns can hold secrets, so the planner neither shows nor logs it.